**Q: I flipped the "Email updates from Anthropic" switch in our Claude Enterprise organization, but I can't find a Save button and nothing said "success." How do I know it stuck?**

There's no Save button to find. This setting, which controls Anthropic's emails to members about new features, tips, and occasional offers, saves automatically and shows no confirmation message afterward. Look at the switch itself, because its position shows the current setting. When turning it off, you do need to select "Turn off" in the dialog.

A failed save is reported explicitly. If the change doesn't go through, you see this message: "Email updates from Anthropic could not be saved. You can try again."